**Q: A client is thinking about moving into a different portfolio, and I want to know the tax hit first. Does Claude have anything for that?**

The J.P. Morgan Asset Management (55ip) connector addresses that question. It is one of the new connectors in Claude for Financial Advisors, Anthropic's suite of connectors and workflow skills for advisors. The connector extends tax transition technology to Claude, so advisors can evaluate the tax impact of moving a client's holdings into a new portfolio. Connectors in this suite let Claude access custodians, asset managers and wealth technology providers, so that an advisor can work with a client's information in one place.